# Shader backdrops in Claude Code mods

A mod is a Claude Code plugin whose code can draw in the interface. In the Desktop app's Code tab, a mod can put a backdrop behind the conversation, and the `Shader` element makes that backdrop move and follow the user's pointer. `Shader` needs Claude Code v2.1.326 or later in the Code tab.

The element combines two layers. Its single child is an `Svg`, a still picture. It also names a shader file: code that runs on the GPU and computes a color for each pixel. The app paints the shader's output over the `Svg`. When the shader can't run, users see the `Svg` with nothing on top, so it should be a finished picture and not a placeholder.

A shader file gets its functions from `claude-code/shader`, a module that Claude Code provides. It defines one or more passes with `picture`, whose callback runs once for every pixel and returns that pixel's color. The default export lists the passes, which run in order:

```typescript
import { picture, shader, vec3, vec4 } from 'claude-code/shader'

const tint = picture(pixel => {
  const color = vec3(0.25, 0.55, 1)
  const alpha = 0.7
  return vec4(color * alpha, alpha)
})

export default shader({ passes: [tint] })
```

The return line shows the color convention. Colors are premultiplied, which means red, green and blue are multiplied by alpha before they go into the `vec4`.

Although the file ends in `.ts`, only a subset of TypeScript is accepted. There are no `while` loops, no recursion, and no imports from other files. The complete rules and the list of callable functions are in the type definitions that you get with the CLI; search them for `claude-code/shader`.